**Our secrets manager just issued a new billing key. How do I swap it into an existing Claude Tag credential?**

Use the Claude Tag API, which is in beta for organizations on a Claude Enterprise plan. A credential is the secret in a bundle that lets Claude call a service without seeing it. Read the credential first to check its hosts and settings, then send a `POST` to its URL with a new `auth` object:

```bash
curl -X POST \
  "https://api.anthropic.com/v1/organizations/claude_tag/bundles/$BUNDLE_ID/credentials/$CREDENTIAL_ID" \
  -H "content-type: application/json" \
  -H "x-api-key: $ANTHROPIC_API_KEY" \
  -H "anthropic-version: 2026-10-21" \
  -H "anthropic-beta: experimental-claude-tag-2026-10-21" \
  -d @- <<EOF
{
  "auth": {
    "type": "bearer",
    "headers": [
      {"name": "Authorization", "value": "Bearer $NEW_BILLING_API_KEY"}
    ]
  }
}
EOF
```

For a `bearer` credential, include every header that the credential needs, even the unchanged ones, because the new `headers` list replaces the old one. Wait a few minutes before revoking the old key at the service.